`--max-items` is the flag that caps results on most `ant` CLI list commands, where `--limit` sets the page size. Five lists of the Claude Admin API, the API for managing an Anthropic organization, depart from that convention: members, invites, workspaces, workspace members and API keys under `ant beta:organization`. On those five, `--limit` does the capping itself.

```bash
ant beta:organization:users list --limit 10
```

This command's output is capped at ten members.